Kofi is a product manager whose customers are event planners and office administrators. None of them program, and he wonders whether an AI model can be offered to them directly within the app they already use, or whether it only suits developers.

monday.com took the first route. The description of the Code with Claude London session "Building AI-native at enterprise scale: monday.com, Doctolib and Delivery Hero" states that monday.com ships Claude inside its product to users who have never written code. That sets it apart from the two engineering-focused bets in the same session: Delivery Hero's autonomous agent and Doctolib's governance of Claude Code. Because monday.com's audience resembles his own, Kofi can watch the recording for its account of what it built and where it broke.